The `sandbox.enabled` key in `~/.claude/settings.json` can keep the **No sandbox** option out of Claude Code's `/sandbox` panel when an administrator has turned on `allowManagedDomainsOnly`. Removing the key from that user settings file restores the option. This is the entry in question:

```json
{
  "sandbox": {
    "enabled": true
  }
}
```

The removal has a wider effect than one project. Bash sandboxing also turns off in the other projects that rely on the user settings file to have it on.